**Microsoft 365 on a GCC High tenant in Claude Desktop**

In September 2026, a contractor's build pipeline rejected the Claude Desktop configuration over a Microsoft 365 field, although the connector still worked on employees' machines. The company's tenant is GCC High.

The field was `authorityHost` on the Microsoft 365 entry of `managedMcpServers`. Claude Desktop v1.40609.0 (2026-08-27) deprecated it, and the published bootstrap JSON schema began rejecting it, so such configurations fail validation in tools that check against the schema. The app itself kept mapping `authorityHost` to `azureCloud` until October 7, 2026, which explains the mismatch. After that cut-off, the entry is rejected and the connector is unavailable until rewritten.

For a GCC High tenant, `authorityHost` is replaced by `azureCloud`:

```json
{
  "server": "microsoft365",
  "azureCloud": "us-gov-high"
}
```